Text and pictures of a failure leave a tool by different exits in the Anthropic TypeScript SDK. A picture, for example a screenshot of a page showing an error, goes out as the return value of the tool's `run` function. A written description can be thrown. The split comes from a Claude API rule: an error result containing anything besides a string or text blocks is rejected. For a tool defined with the beta helper `betaZodTool`, this means returning an `image` block for visual evidence and keeping to a string or text blocks when throwing `ToolError`.